**Q: I put our forward proxy URL, password included, under `setup.extraEnv` in the Claude Enterprise MCP tunnel Helm values. Anything else to do?**

Two fixes are needed. First, the address goes in two places, because the tunnel client needs it as well as the setup component. Second, take the password out: the pod spec and the Helm history both store the address. When a forward proxy requires credentials, the preferred approach is a rule on that proxy that lets the tunnel stack through without them.

```yaml
setup:
  extraEnv:
    - {name: HTTPS_PROXY, value: "http://proxy.example.corp:3128"}
tunnel:
  client:
    extraEnv:
      - {name: HTTPS_PROXY, value: "http://proxy.example.corp:3128"}
```

Merge these values into `values.yaml`, reusing keys that are already there, such as `tunnel`.